**Resuming Claude's work on a pull request after the watch ended**

A keypress, an error or a usage limit can end a watch, the ongoing pull request work that Claude does from your Claude Code session. To get it going again, check out the branch of your own open pull request and go to the Claude Code prompt. If you named a base branch or a review bot earlier, name it again in the new command. The command to type is `/steward`.